Claude Sonnet 5.6 and Claude Opus 5.6 share a version number but differ on Microsoft Foundry (hosted on Azure). There, interleaved thinking, which is reasoning between tool calls, is Available through the Messages API for Claude Sonnet 5.6, while Claude Opus 5.6 has no entry. Within Microsoft Foundry, Claude Opus 5.6 appears for this feature only under Microsoft Foundry (hosted on Anthropic), where its status is Available.